**Didn't Curative shrink its contracting staff once the Gwen agent took over the deals?**

No, the team got larger. As of Anthropic's November 10, 2026 article, the health insurer's contracting team had grown from 45 to about 55 people since the launch of Gwen, its Claude-based provider-contracting agent. Each person was about 2.5 times as productive.

The work is divided by type. Staff hand Gwen the cold outreach and the paperwork, and they take over warm leads by phone. Curative also pays its contracting team on Gwen's deals, so that people and agents share one target.